**Timeline of a Zoom RTMS stream, message by message**

The partner-built Zoom plugin in the anthropics/knowledge-work-plugins repository includes an RTMS skill, and one of its examples implements the RTMS protocol by hand, without the SDK. RTMS needs two WebSocket connections: a signaling WebSocket for control and a media WebSocket for data. Every message carries a numeric `msg_type`. A stream runs through these stages.

1. **Signaling handshake.** The client opens with `msg_type` 1, SIGNALING_HAND_SHAKE_REQ. The server answers with 2, SIGNALING_HAND_SHAKE_RESP, which contains the media URL.
2. **Media handshake.** After connecting to that URL, the client sends 3, DATA_HAND_SHAKE_REQ, with its media parameters. The reply is 4, DATA_HAND_SHAKE_RESP.
3. **Ready signal.** The client returns to the signaling socket and sends 7, CLIENT_READY_ACK, to say that it is ready to receive media.
4. **Data delivery.** The server pushes content on the media socket: 14 MEDIA_DATA_AUDIO, 15 MEDIA_DATA_VIDEO, 16 MEDIA_DATA_SHARE for screen share, 17 MEDIA_DATA_TRANSCRIPT and 18 MEDIA_DATA_CHAT.
5. **Notifications on signaling.** A client subscribes to events with 5, EVENT_SUBSCRIPTION. From the server come 6 EVENT_UPDATE (an event notification), 8 STREAM_STATE_UPDATE (the stream state changed) and 9 SESSION_STATE_UPDATE (the session state changed).
6. **Closing.** The example's March 2026 notes say that STREAM_CLOSE_REQ (21) and STREAM_CLOSE_RESP (22) let the backend terminate a stream cleanly.

The close request travels over signaling and names the stream. In the code, `signalingConnections` is a map from stream ID to signaling socket.

```javascript
function closeStream(streamId) {
  const signalingWs = signalingConnections.get(streamId);
  if (!signalingWs) return;

  signalingWs.send(JSON.stringify({
    msg_type: 21, // STREAM_CLOSE_REQ
    rtms_stream_id: streamId
  }));
}
```